**Authentication for List Service Accounts**

The Claude API's List Service Accounts endpoint, `GET /v1/organizations/service_accounts`, requires an OAuth access token that carries the `org:admin` scope. Admin API keys are not accepted by this endpoint. The token is sent as a Bearer credential in the `Authorization` header. It comes either from `ant auth login --scope org:admin` or from a workload identity federation (WIF) rule.